**Q: Who on our side has to do the Claude Console part of connecting a Cloud Storage bucket for Enterprise Frontier Safeguards, and how do I know we're even eligible?**

Your organization needs access to Enterprise Frontier Safeguards (EFS), which is in beta. On Claude Platform, the [Programs](https://platform.claude.com/settings/programs) page in the Claude Console shows EFS with a **Configure** button if you have access. You also need an Organization Admin in the Claude Console, who gets the setup file and connects the Google Cloud Storage bucket. On Claude Models on Google Cloud (Anthropic managed), that person is someone holding `roles/claude.admin` on the Google Cloud project whose organization will use the bucket.